After a pilot, a bakery chain decided against its ingredient-forecasting vendor. A developer wants a short Python snippet that takes the vendor's key away from Claude in Slack without anyone clicking through settings.

The key is a credential on a Claude Tag Bundle, and the Claude Tag API (beta, Claude Enterprise organizations only) deletes it as long as it isn't read-only. With the Python SDK, the credential's `apc_` ID goes first and the Bundle's `capp_` ID is a keyword argument. The Enterprise Admin API key in `ANTHROPIC_API_KEY` needs the `write:claude_tag` scope.

```python
import anthropic

client = anthropic.Anthropic()

deleted = client.beta.organization.claude_tag.bundles.credentials.delete(
    "apc_01SvpyRQK3nN6eH9uhRA7n1q",
    bundle_id="capp_011CZkZjLP1cWxj5EtMmdgbq",
)

print(deleted.bundle_credential_id)
```

Claude's access ends within about a minute. The call can't be undone, and the key itself keeps working at the vendor until it's revoked there. A read-only credential has to be deleted in claude.ai.